**Where to run an Agent SDK agent for development or an internal tool**

If you are iterating on a Claude Agent SDK agent, building an internal tool, or serving just one tenant, your own machine or one VM is a suitable place to run it. The Claude Cookbook's Python Agent SDK hosting guide of May 22, 2026 matches these needs to its lowest tier, ahead of managed serverless and cluster hosting. That tier, numbered 1, is plain Docker.